**See what is stored, look closer, remove what is no longer needed**

Housekeeping for files uploaded to the Claude Files API comes down to three actions: viewing the uploads, checking one of them, and removing one from the workspace. Removal is permanent, so checking a file first is worthwhile. In the Python SDK, viewing is `client.files.list()`, checking is `client.files.retrieve_metadata(file_id)`, and removing is `client.files.delete(file_id)`, where `file_id` is the ID of the stored file.

```python
print(client.files.list())
print(client.files.retrieve_metadata(file_id))
client.files.delete(file_id)
```